**Running, pausing and resuming a Managed Agents deployment in Python**

To run a Managed Agents deployment and get a `BetaManagedAgentsDeploymentRun` back, the Anthropic Python SDK sends POST `/v1/deployments/{deployment_id}/run`, which is the beta method `client.beta.deployments.run`. Pausing a deployment goes to `/v1/deployments/{deployment_id}/pause`, and lifting the pause goes to `/v1/deployments/{deployment_id}/unpause`. Those two POST requests answer with the `BetaManagedAgentsDeployment` and not with a run object, and their methods are `client.beta.deployments.pause` and `client.beta.deployments.unpause`.

```python
# client: Anthropic Python SDK client
deployment_run = client.beta.deployments.run(deployment_id)  # BetaManagedAgentsDeploymentRun
paused = client.beta.deployments.pause(deployment_id)        # BetaManagedAgentsDeployment
```